**Troubleshooting: "Your organization has disabled API key authentication" in Claude Code**

**Symptom.** Claude Code refuses to work and prints `Your organization has disabled API key authentication`, followed by a `·` and a short recovery hint. Only Claude Code v2.1.169 and later show this message.

**Cause.** An admin of your Console organization has switched off API key authentication. Claude Code is still presenting an API key with its requests, and the API turns that key away.

**Reading the hint.** The text after the dot depends on where Claude Code got the key. There are five variants:

```text
Your organization has disabled API key authentication · Run /login to sign in with your claude.ai account
Your organization has disabled API key authentication · Unset ANTHROPIC_API_KEY to use your claude.ai account instead
Your organization has disabled API key authentication · Unset ANTHROPIC_API_KEY and run /login to sign in with your claude.ai account
Your organization has disabled API key authentication · Unset the apiKeyHelper setting and run /login to sign in with your claude.ai account
Your organization has disabled API key authentication · Sign in again with your claude.ai account
```

The fifth line belongs to sessions that the Claude Desktop app runs, for example the Code tab or Cowork. In those sessions you sign in again from the app itself.

**The common mistake.** `/login` is the Claude Code command for signing in, and it is a natural first attempt. It has no effect on this error while a key is still being supplied by an environment variable or by `apiKeyHelper`, the setting that gets a key from a script. Both of those rank above `/login` in Claude Code's authentication precedence. When the hint names `ANTHROPIC_API_KEY` or `apiKeyHelper`, remove that source of the key first and sign in afterward.